A client that watches only per-thread events can miss the moment a Claude Managed Agents session pauses at its budget. The gap opens when one request does two things at once: it crosses the cap and it completes the thread's turn. In that case the thread reports a normal finish, `stop_reason: end_turn`, and says nothing about the budget. The pause is still recorded one level up, so detection belongs on the session's own `stop_reason`, which reads `budget_reached`.